**Telling a channel's own setting from an inherited one**

Code that needs to know whether a Claude Tag setting belongs to a Slack channel or was inherited from a higher settings level should not test the value for null. The reliable signal is the level that the value comes from. The Claude API's beta Get Slack Channel endpoint reports that level in both modes, with `include_inherited=true` and without it, in the response object called `sources`.